`sts:AssumeRole` and `sts:SetSourceIdentity` are the two actions that the trust policies of the transcripts and review roles allow, in the Enterprise Frontier Safeguards (EFS) setup for a customer-held Amazon S3 bucket on Claude Platform. Assuming either role requires an `sts:ExternalId` of `anthropic-efs:${OrganizationId}:${UserProfileId}`, or `anthropic-efs:${OrganizationId}` if there is no user profile ID. Setting a source identity is allowed only with one of the three identities that the role lists. A source identity names the job of an Anthropic session, and CloudTrail records it.